The Binder Gauntlet sample README, in Anthropic's life-sciences repository, gives several reasons for calling the PD-L1 IgV domain a good first target. It is a single rigid domain, it has many public structures, and its functional face is well characterised. Public complexes exist with both its natural partner and an engineered high-affinity partner, and these double as positive controls. The README adds a warning: the same features make PD-L1 an *easy* target for structure-based design, so users should not "read a good run here as a forecast for your own targets."